**Q: My call for the default Claude Code managed settings came back with `"settings": null`. So nobody ever configured defaults, correct?**

That's only one of two possibilities. On `GET /v1/organizations/claude_code/managed_settings/rbac_group_default` (Claude Code Managed Settings API, beta, Claude Enterprise only), a `null` in `settings` means either that no defaults are set or that the stored document can no longer be read.

Look at `updated_at` in the same response. It is `null` only when no default settings are set. If both fields are `null`, there are no defaults. If `settings` is `null` while `updated_at` holds a timestamp, a document exists but has become unreadable, and `settings` will stay `null` until that document is replaced.